**I'm reading through our Compliance API activities and there's a "workspace removed" event for a telemetry destination, but nobody on my team remembers editing that list. What could have triggered it, and what does it change?**

A `platform_telemetry_destination_workspace_removed` activity in `GET /v1/compliance/activities` has two possible causes: someone changed the destination's workspace list, or the destination itself was deleted. Deletion would explain an event with no list edit, and it is recorded as `platform_telemetry_destination_deleted`.

The effect follows the list type. On an "include" list, the destination stops receiving that workspace's spans. On an "exclude" list, removal lifts the exclusion and the destination receives the spans again, unless the destination was deleted.